A meeting-notes chatbot on Claude Opus 5.5 saves conversations and reloads them later. On reload, plain string content becomes a single text block, text is trimmed at both ends, and runs of spaces inside paragraphs are collapsed. The developer wonders which of these cleanups are harmless.

Opus 5.5 has preserved thinking: the Claude API compares the conversation as sent with the record in each `thinking` block's `signature`. The comparison treats a string and a single text block as equivalent. It overlooks leading and trailing whitespace of a text block, and it skips text blocks containing only whitespace.

Whitespace inside the text is different. Turning two spaces between words into one counts as an edit and invalidates every thinking block after it. The conversion and trimming can stay, while the collapsing step must stop touching messages that were already sent.